**The `.env` file on an added MCP tunnel host**

`.env` holds the tunnel ID, tunnel domain and image digests for a Docker Compose host added to a Claude Enterprise MCP tunnel. Take its four values from the file on the first host, the one set up first. These commands create the deployment directory, the file and the `data` directory:

```bash
mkdir -p mcp-tunnel/config && cd mcp-tunnel
cat > .env <<'EOF'
TUNNEL_ID=tnl_01...
TUNNEL_DOMAIN=abc123.tunnel.anthropic.com
PROXY_IMAGE=us-docker.pkg.dev/anthropic-public-registry/images/tunnel-gateway@<gateway-digest>
TUNNEL_CLIENT_IMAGE=us-docker.pkg.dev/anthropic-public-registry/images/tunnel-client@<client-digest>
EOF
sudo install -d -m 0700 -o 65532 -g 65532 data
```